Every time Amara ships a new version of her Claude Code plugin, she types a git tag by hand. Last month she mistyped the number, and the release went out under a tag that she had to delete and recreate.

Claude Code has a command for this step. Version 2.1.118, released April 23, 2026, added `claude plugin tag`, which created release git tags for plugins with version validation.

```bash
claude plugin tag
```

Tags matter to her users as well. From Claude Code 2.1.119, released the same day, a plugin pinned by another plugin's version constraint auto-updated to the highest git tag that satisfied the constraint. Amara can replace her manual tagging step with the command once `claude --version` shows 2.1.118 or later.